Nadia administers her university lab's Google Cloud project, through which the lab uses Claude. She wants to send the lab's Claude traces to a collector and needs the right address for the request.

On Google Cloud (Anthropic managed), a telemetry destination, meaning an OpenTelemetry endpoint registered for the organization, is created by POSTing to a `claude.googleapis.com` URL that includes the project:

```
https://claude.googleapis.com/v1/projects/$ANTHROPIC_GOOGLE_CLOUD_PROJECT/locations/global/claudeOrganization/invoke/v1/organizations/telemetry_destinations
```

She sets `ANTHROPIC_GOOGLE_CLOUD_PROJECT` to her project. The location segment is `global`, and after `claudeOrganization/invoke` comes the familiar path `/v1/organizations/telemetry_destinations`. The request sends `Content-Type: application/json`, `anthropic-version: 2026-10-21`, and a Google access token as the Bearer credential. A body of `{"endpoint_url": "https://gateway.example.com", "workspaces": {"type": "all"}}` covers every workspace.